Ravi develops an app that runs sandboxed helpers on Windows, and those helpers really do need to read a store in the user's folder that the sandbox protects. He finds no setting for it in the configuration file.

There is none. In Anthropic Sandbox Runtime (srt), whose Windows support is in alpha, an embedding program that means to open a protected store to its sessions for reading passes the path to `initialize()` itself, and the option is not a configuration key:

```js
SandboxManager.initialize(config, askCallback, false, { dangerouslyAllowReadOfProfileExclusions: [path] })
```

The option admits an `allowRead` path that is a protected path, one excluded from the profile read grant, or that lies inside one. It never admits a write root, and it never admits any path above an exclusion, so Ravi's helpers get reading only.